**Q: New to the Claude Compliance API. I see a group event with an ID starting with `svac_` among the members. Is that a person?**

No, an ID beginning with `svac_` belongs to a service account. If the event's type is `group_member_added`, it means one or more members were added to the group named in `group_id`. The `member_ids` array on that activity lists the tagged IDs of whoever was added: user IDs for people, and `svac_...` IDs when a service account was added. A single activity can cover several members, so iterate over the array rather than expecting one ID. Note also that `member_ids` is optional in the response from `GET /v1/compliance/activities`, while `group_id` is required.